**Q: I'm a bit nervous about an AI changing my shared Google files on its own. Does Claude's add-on ask first, or does it just go?**

By default it asks. The Claude for Google Workspace add-on has two editing modes, and you choose how much Claude does by itself. The default is "Ask before edits": every change shows up as an approval card with a summary, and Claude holds off on the edit until you approve it. The other mode, "Accept all edits", has Claude work through the whole task and apply its changes without pausing. Anthropic described both modes when it announced the add-on's public beta on October 6, 2026.